A bootcamp instructor named Lena has a ten-minute slot to show students several AI agents cooperating live. She worries that such a demo needs a special framework, a special account or a long wait.

The Claude Cookbook's "Async multi-agent orchestration" recipe (June 8, 2026) needs none of these. It runs on the public Anthropic Python SDK plus asyncio, works with any API key, and typically finishes in under thirty seconds. Lena installs the SDK with `pip install -qU anthropic`, puts her key in the `ANTHROPIC_API_KEY` environment variable, and creates the asynchronous client, which reads that variable:

```python
import asyncio
import anthropic

MODEL = "claude-opus-4-8"
client = anthropic.AsyncAnthropic()  # reads ANTHROPIC_API_KEY from env
```

The `MODEL` value names Claude Opus 4.8, and it is meant to be swapped for the newest Claude model available to her.